**A second server address hides the connector's test button**

Listing two server addresses is enough to keep a connector, or its test button, out of the Claude Console during the beta of connector sign-up. So is an unpublished listing, or one that isn't **Verified**. The viewer matters as well: an account missing either the Console Admin role or a role that manages the listing is another cause. Also confirm that the listing shows **Always required** under **Authentication requirement**.